**What's the practical difference between `jwt_issuer_mismatch` and `jwt_kid_not_in_jwks`? Both came up while wiring Idira SWA to the Claude API.**

Both Workload Identity Federation reasons lead you to the issuer URL, but the checks differ.

For `jwt_issuer_mismatch`, look at the `iss` claim in your JWT-SVID, the token that Idira Secure Workload Access (SWA) issues. If `iss` is your SWA trust domain's issuer URL, set the federation issuer's `issuer_url` to precisely that string. A trailing slash counts, so copy it if it's there.

For `jwt_kid_not_in_jwks`, check which issuer your rule uses. It has to carry the SWA issuer URL, not the issuer URL of your Kubernetes cluster. If the URL is already correct, investigate key rotation and caching next.